**Sticky routing defined**

Sticky routing, a behavior of the Claude API's server-side fallback beta, remembers that a fallback model answered in a conversation. Later requests in that conversation go directly to that model, provided they set `fallbacks`. For a turn served this way, the model named in the request never runs, so it generates no bill, and the turn counts against the fallback model's rate limits alone. The routing is best effort, so a given turn may still reach the requested model.